A webhook handler for Zoom Phone's completed events faces two successive renames on both the callee side and the caller side, according to the partner-built Zoom plugin for Claude. In the webhook migration map of its phone skill, `phone.callee_call_element_completed` is the final name, reached through `phone.callee_call_history_completed` from the original `phone.callee_call_log_completed`. Likewise `phone.caller_call_element_completed` is reached through `phone.caller_call_history_completed` from `phone.caller_call_log_completed`.